**What a lost database costs a Claude apps gateway with spend limits**

Spend tracking and spend caps both disappear if the Claude apps gateway loses its PostgreSQL database. Gateway replicas are stateless, and the record of what each principal has spent and which caps are configured lives in database tables. For a deployment that has spend limits in use, the safeguard is a regular backup of that database.